**Q: What can the Agent Battle Minecraft bot actually do? Full list, please.**

The bot in the Agent Battle workshop (anthropics/cwc-workshops) supports eight actions through its `POST /action` endpoint. Each request gives the action's name and an `args` object. A question mark marks an optional argument.

| Action | Args |
|---|---|
| `mine_block` | `{name, max?}` |
| `craft_item` | `{name, count?}` |
| `smelt` | `{input, fuel, count?}` |
| `go_near` | `{block_name?, entity_name?, pos?}` |
| `place_block` | `{name, against?}` |
| `equip` | `{name, destination?}` |
| `drop` | `{name, count?}` |
| `chat` | `{text}` |

As an example, this request body asks the bot to mine oak logs with `max` set to 3:

```json
{"name":"mine_block","args":{"name":"oak_log","max":3}}
```

Only one of these actions runs at a time.